**Collecting several JSON outputs from one Claude reply**

A very long, complicated prompt may ask Claude for several JSON dictionaries at once, and then a string search for braces cannot separate them. The fix is to tell Claude which tags go around each item:

```
Put this dictionary in <athlete_sports> tags.
Put each of these additional dictionaries in separate <athlete_name> tags.
```

A Python regex retrieves each tagged block from the reply text `message`:

```python
athlete_name_dicts = [
    json.loads(d)
    for d in re.findall("<athlete_name>(.+?)</athlete_name>", message, re.DOTALL)
]
```

All Claude models support this tag technique. On current models the request must not end with an assistant message, which returns a 400.